`for (var event : stream)` reads a Claude Managed Agents session's events one at a time, directly from the stream object that `streamStreaming` returns under the `beta()` namespace. This form of iteration has a version condition: it needs release 3.3.0 of the Anthropic Java SDK or a newer one. The SDK is the Maven artifact `com.anthropic:anthropic-java`, so that dependency's version decides whether the loop is usable.

```java
try (var stream = client.beta().sessions().events().streamStreaming(session.id())) {
    for (var event : stream) {
        if (event.isSessionError()) System.out.println("\n[Error]");
        else if (event.isSessionStatusTerminated()) break;
    }
}
```